A visualization that clarifies a concept, a burst quiz aimed at weaknesses, or a quick two-minute explainer for review on the go could each be the right next step for a student. Choosing the most personalized one by examining the student's notes and previous quizzes is a longer-term goal, described by Notability's Chief Product Officer Marc Provost. He envisions it as a fully agentic version of Notability Learn, the Claude-powered study tool in the Notability note-taking app.